**One on/off switch for three tiers of a newsroom tool**

A newsroom fact-checking tool routes conversations to Claude Haiku 5.5, Claude Sonnet 5.5 or Claude Fable 5.2, and a single flag enables idle-time refreshes for all three. The flag should be set per model.

Each refresh is a keep-alive request, a `max_tokens: 0` replay that renews the 5-minute prompt cache and costs little more than a cache read. That read price varies:

| Model | Cache read, relative to input price |
| --- | --- |
| Claude Fable 5.1, Claude Fable 5.2 | 0.025x |
| Claude Opus 5.5, Claude Sonnet 5.5 | 0.05x |
| Claude Haiku 5.5 | 0.1x (standard) |

By list prices, a Haiku 5.5 keep-alive request costs twice as much, relative to input price, as on Opus 5.5 or Sonnet 5.5. Haiku 5.5 therefore follows the any-model rules, choosing between the 5-minute default and the 1-hour duration.